Digest pinning is the recommended way to reference container images in an MCP tunnel stack on Claude Platform (research preview): each image is pinned by its SHA-256 digest. Pinning is paired with a second habit, tracking new proxy releases, so that the images stay updated. Both are part of the hardening guidance for operating a tunnel.